Before her company adopted the Enterprise Admin Console, Ingrid pushed a Claude Code managed settings file to every engineer's laptop. She now wonders whether to delete those files or leave them in place.

The rule is to keep a computer's managed settings only if she needs something that the console can't set. If she does keep them, she adds her organization's ID to them:

```json
{
  "forceLoginOrgUUID": "xxxxxxxx-xxxx-xxxx-xxxx-xxxxxxxxxxxx"
}
```

With `forceLoginOrgUUID` in place, the computer follows the console too, and it refuses other organizations. There's an exception: if developers need an Anthropic API key, Ingrid names the organization in `allowedAdminConsoleOrgUUIDs` instead, which requires Claude Code 2.1.336 or later.